"In what order do I turn things back on?" asks the developer of an escape-room booking site. Its web app calls an agent server, its own workers run beside it, and Argo CD manages the deployment.

For a database restore on self-hosted Claude Managed Agents, both the workers and the calling applications are stopped beforehand. They return at different moments:

- **Workers** start after workspace retention (`CMA_SANDBOX_WORKSPACE_KEEP` or `dispatcher.retentionDays`) has been set to `0`.
- **Applications** start after a test: open a session with an agent that isn't paused and confirm that it can run a command.

Argo CD needs attention before anything is stopped. With automated sync on, it can revert the changes and restart stopped components. Sync stays off until everything is running again and Argo CD's source matches what was deployed.